An associate is starting the sale of a logistics business. She needs a short description of the company that leaves out its name, and she needs to work out who might want to buy it.

Two commands in the Investment Banking Plugin, from Anthropic's `anthropics/financial-services` repository, handle these jobs:

```
/teaser [company]
/buyer-list [company]
```

`/teaser [company]` produces an anonymous one-page company teaser, which meets her first need because it is both brief and unnamed. `/buyer-list [company]` builds the buyer universe for the company and covers two kinds of buyer, strategic and financial. In both cases she types the logistics company's name in place of `[company]`. Teasers and buyer lists belong to the plugin's Deal Materials features, alongside CIMs (Confidential Information Memorandums) and process letters. The repository leaves verification of each output to her.